**Q: I run display ads through Google's DV360 and I'm fairly new to Claude. Is there anything that lets me work on my DV360 account from inside Claude itself?**

Yes. The Claude marketplace on claude.com lists a plugin called Display & Video 360 by Markifact. DV360 is the short name for Display & Video 360, and the plugin's listing opens with the line "Create, manage and report on DV360 in Claude." Those three verbs describe its scope: setting new things up, adjusting what already exists, and getting reports back, all from within Claude. The listing calls the integration Markifact's Display & Video 360 MCP, so either name points to the same marketplace entry.